**Q: What stops Claude from running any shell command it likes in my workflow?**

Every Bash command has to clear one of two checks. In Claude Code Action, a Bash command runs only if an allow rule covers it or the safety review passes it. An allow rule is a rule you set to permit a tool call. The safety review is the other route: in auto mode, the default, it can pass a call that falls outside your allow rules. A command that satisfies neither check does not run, which is why the documentation lists "Run Bash Commands Unchecked" among the things Claude cannot do.